**Q: I expected Anthropic's `/code-review` command to comment on style and possible edge cases, like a thorough human reviewer. It does that, right?**

It is told not to. The `/code-review` command in the code-review plugin (anthropics/claude-plugins-official) asks its review agents for "HIGH SIGNAL" issues only, of three kinds. The first is code that will fail to compile or parse: syntax errors, type errors, missing imports, unresolved references. The second is code that will definitely produce wrong results regardless of inputs. The third is a clear, unambiguous violation of a CLAUDE.md guideline file where the exact rule can be quoted. Agents must not flag style or quality concerns, potential issues that depend on specific inputs or state, subjective suggestions, or anything they aren't certain is real. The command gives its reason: "False positives erode trust and waste reviewer time."